**Q: New to Managed Agents. If a custom tool call comes through marked `deny`, do I have to send back an error result so the session doesn't get stuck?**

You don't need to send anything. In Claude Managed Agents (beta), the `evaluated_permission` field on an `agent.custom_tool_use` event is the server's permission decision for that call. A value of `deny` means the call is not for your client to run, so do not execute the tool.

The server closes a denied call itself with an error result. If your client sends a `user.custom_tool_result` for that id anyway, it has no effect. This differs from `allow`, where the call waits for you to run the tool and send the result, and from `ask`, where it waits for a `user.tool_confirmation`.